"Customizing plugins is currently only available in the desktop app's Cowork mode." Claude is told to give this message and stop when a plugin's directory cannot be located, since a remote container is the likely cause. Customization depends on reaching two mounted directories, `mnt/.local-plugins` and `mnt/.plugins`, in the Cowork desktop app environment. Both the requirement and the message come from cowork-plugin-customizer, a skill in Anthropic's knowledge-work-plugins repository that tailors plugins to an organization.